**I heard the check on Claude's own actions was added to Claude in Chrome after the pilot. True? And what's it supposed to accomplish?**

True. In its August 12, 2026 announcement, Anthropic said of the Claude in Chrome browser extension, "Since the pilot, we've added a check on Claude's own actions." The check is separate, and it reviews consequential actions, like submitting a form or sending a message, against the user's original request, blocking whatever doesn't match. It works with the "automatically approve" setting, under which Claude doesn't stop for permission at every step. Anthropic's stated result is that the arrangement "creates fewer interruptions while maintaining oversight."